**Q: I've just been put in charge of bringing Claude to our whole sales org, and honestly I'm not sure where to begin. A colleague told me Anthropic's guide for revenue leaders only covers setup and says nothing about measuring results. Is that right?**

Your colleague is mistaken on that point. Anthropic's guide "Building an AI-native revenue organization" does address measurement: it includes a framework for measuring ROI, or return on investment. The guide is written for revenue leaders and explains how they can roll out Claude across a sales organization. Anthropic describes three parts of its coverage. One is the setup decisions, another is a rollout plan divided into three phases, and the third is the ROI measurement framework.